Mireille teaches history by day and has spent two years of evenings building a small role-playing game in RPG Maker MZ. Playtesters keep reporting odd behavior, she has no budget for tools, and she is nervous about anything that might rewrite her project files.

Living World Kit Lite for RPG Maker, a plugin by oasis-b listed in the Claude marketplace on claude.com, fits her case. According to its listing, the plugin lets Claude find the bugs in an RPG Maker MV or MZ project and show how to fix them. The listing describes it as "Free and read only," which covers both of her worries: it costs nothing, and it reads the project without changing it. The fixes remain hers to make. She adds the plugin from its marketplace page with the Add to Claude button.